**Bucket width for a report by project and chat or session tag**

Hourly and minute buckets are ruled out when a usage or cost report is split both by project and by a tag that includes chats and sessions. Claude Platform's Usage and Cost Analytics API allows only daily buckets or none for that pairing, so set `time_bucket_width` to `1d` or leave it out. The pairing is `claude_project_id` with `tags.claude_apps[<key>]` in `group_by[]`. This is one of the exceptions to the general rule that `claude_apps` grouping follows the project tag grouping limits. These reports are beta, under `analytics-usage-cost-2026-08-24`.